**CLAUDE.md files and skills in Anthropic's prompting advice**

CLAUDE.md files and skills are two of the steering methods that Anthropic's guide "Best practices for prompt engineering for 2026" (November 10, 2025) names as homes for standing instructions. The guide recommends moving instructions into them, or into other steering methods, when you want those instructions applied to every session rather than every prompt.